# Glossary: data behind two Compliance API read scopes

These terms describe what a Compliance Access Key (the scoped `sk-ant-api01-...` credential for Claude Enterprise organizations) can read with `read:compliance_activities` or `read:compliance_org_data`.

**Activity Feed.** The Compliance API's record of events, read with `read:compliance_activities`. An audit pipeline that consumes nothing else needs no other scope. A key covering the parent organization sees events for the parent and for all linked organizations, the workload organizations beneath it.

**Organization metadata.** Names, types, roles, and groups, available through `read:compliance_org_data`. The groups are visible, but their membership is not: group members and user listings belong to `read:compliance_user_data`.

**Effective settings.** The settings in force for organizations under the parent organization, also read with `read:compliance_org_data`.

**Security posture.** The current results of most of an organization's security controls, along with the attestations that the response shows. The scope is `read:compliance_org_data`.

**Attestation author.** The user ID of whoever made a Security posture attestation, where the endpoint returns it. The key must hold both `read:compliance_org_data` and `read:compliance_user_data` to read it.

**Plugins and plugin marketplaces.** Read through the Admin API with `read:compliance_org_data`. Members' personal plugins and their files are included.

**Connectors and connector requests (beta).** The organization's connectors and the connector requests that members make, read through the Admin API with the same scope. Plugin and connector reads identify members: user IDs are present, and some of the reads carry names and email addresses too.